A research director must sign off on valuations drafted for her team, and she wants to know what the drafts were aiming for so she can judge them on the same terms.

The dcf-model skill in Anthropic's anthropics/financial-services repository carries a quality rubric that every discounted cash flow (DCF) model must maximize for. It has six criteria:

1. Realistic revenue and margin assumptions based on historical performance.
2. Appropriate cost of capital calculation with proper CAPM (capital asset pricing model) methodology.
3. Comprehensive sensitivity analysis showing valuation ranges.
4. Clear terminal value calculation with supporting rationale.
5. Professional model structure enabling scenario analysis.
6. Transparent documentation of all key assumptions.

She can read each draft against these six points. The repository's README says its agents draft analyst work product for review by a qualified professional and that every output is staged for human sign-off.